**Q: Someone told me a Daytona sandbox for Claude Managed Agents can be paused and picked up later without losing its state. True?**

True. Daytona is a supported provider for self-hosted sandboxes, the customer-controlled environments where Claude Managed Agents execute tools, which Anthropic released in public beta on May 19, 2026. Anthropic's announcement says a Daytona sandbox can be paused and restored with full state preserved. It describes these sandboxes as "full composable computers, long-running and stateful," with the same primitive serving a quick burst or an agent that works for hours. While a session runs, the sandbox stays accessible over SSH or through an authenticated preview URL.